Logging what Claude said from a TypeScript program means testing each piece of the reply before reading it. A Claude API response delivers its content in blocks, and the text lives on the blocks whose `type` is `"text"`. With the Anthropic TypeScript SDK, the check is `block.type === "text"`, the value is `block.text`, and the collection to iterate is `message.content`.

```typescript
import Anthropic from "@anthropic-ai/sdk";

const client = new Anthropic();
const message = await client.messages.create({
  model: "claude-opus-5-6",
  max_tokens: 1000,
  messages: [{ role: "user", content: "Why is the sky blue?" }]
});

for (const block of message.content) {
  if (block.type === "text") console.log(block.text);
}
```